# Decision Guide: Planning a SOX Control Test

The audit-support skill in Anthropic's finance plugin helps professionals test internal controls over financial reporting under SOX 404. The questions below apply its guidance to the planning stage. The skill does not give audit or legal advice, so a qualified financial professional should review the result.

**What is being tested?** The skill's workpaper, the record of a single test, opens with control identification: the control's ID, a description of what is done, by whom and how often, the type (manual, automated or IT-dependent manual), the frequency, and the risk and assertion addressed.

**How often does the control run?** Frequency and risk level determine the recommended sample.
- An annual control (population 1) needs 1 item whether risk is low, moderate or high.
- A quarterly control (population 4) needs 2, 2 or 3 items at low, moderate or high risk.
- A monthly control (population 12) needs 2, 3 or 4.
- A weekly control (population 52) needs 5, 8 or 15.

**Is random selection practical?** If no sequential listing of the population exists and the items are relatively homogeneous, the skill points to haphazard selection. The method is simple and needs no technology, but it is not statistically valid and is open to unconscious bias.

**If haphazard selection is chosen, how are items picked?** Choose them with no specific pattern, spread them over the entire population period, and resist tendencies such as always taking items at the top or picking round numbers.

**Where is the choice recorded?** It belongs in the test design part of the workpaper, which sets out the sample selection methodology and its rationale along with the test objective, the step-by-step procedures and the evidence expected from an effective control.